`max_content_tokens` guards a Claude web fetch request against pulling in content large enough to consume excessive tokens. The web fetch tool on the Claude API has no usage fee, but fetched content is billed at standard token rates once it joins the conversation context, and sizes vary widely: a 500 kB research paper PDF comes to about 125,000 tokens. Choose a value for the parameter that suits both the use case and the budget.